**Q: I've heard that touching `effort` at all wipes the Claude API prompt cache. Even if I just write out the default value?**

Writing out the default is safe. Setting `effort` explicitly to the model's default is the same as omitting it, so the prompt cache survives. What you heard applies to changing top-level `effort` between requests, which you should treat as starting the cache over.

A per-message effort change is a separate case. It keeps the cache only where both the model and the `thinking` setting your code sends accept it. If either one does not, the API returns a 400 error. Check the Per-message Effort documentation for supported models and settings before relying on it.